`query()` in Claude's Python Agent SDK has this signature:

```python
async def query(
    *,
    prompt: str | AsyncIterable[dict[str, Any]],
    options: ClaudeAgentOptions | None = None,
    transport: Transport | None = None
) -> AsyncIterator[Message]
```

The bare `*` makes all three arguments keyword-only, so a caller writes `prompt=...` and never passes the prompt by position. `options` and `transport` default to `None`. The return value is an async iterator that yields messages from the conversation as they arrive.